**Handling a failed tool use with a hook in Python**

When a tool use fails during a session of the Python Claude Agent SDK, a developer may want a hook callback to deal with it. Release 0.1.26 introduced a hook event dedicated to that case. Its input is typed as `PostToolUseFailureHookInput`, and its hook-specific output is typed as `PostToolUseFailureHookSpecificOutput`. The event that these two types belong to is named `PostToolUseFailure`.